# Troubleshooting: Claude Code requests lack the headers from `customHeadersHelper`

**Applies to:** Claude Code v2.1.341 or later, where the `customHeadersHelper` setting runs your command to generate extra HTTP headers for a gateway.

**Symptom:** Model requests reach the gateway without your header, or with an old token.

**First check:** Run `/status`. If the command failed on its first run, or on a rerun caused by an expiring JSON Web Token (JWT), a `401`, or a `403`, requests go out with none of the command's headers and `/status` shows the error.

**If the old token is still being sent:** The headers may simply be cached, or a timed rerun may have failed. When the rerun that follows five minutes, or your configured interval, fails, requests keep the previous headers.

**Reasons the command fails** include these:

- It exits with a nonzero code.
- It needs more than 30 seconds.
- Its output sets an `Authorization`, `Host`, `x-api-key`, `If-*`, or `anthropic-*` header.

**If the command runs less often than you expect:** Claude Code caches the headers and reruns the command for a request in three cases.

1. The cached headers have passed five minutes of age, or the interval set with the `CLAUDE_CODE_CUSTOM_HEADERS_HELPER_TTL_MS` environment variable.
2. A JWT in the headers will expire within 30 seconds. This case counts only if the token had more than 30 seconds left when the command printed it.
3. The request comes back with `401` or `403`.

**If a rejected request isn't resent:** After a `401` or `403`, Claude Code sends the request again once, on the condition that the fresh headers differ from the old ones. A command that prints the same token again doesn't meet that condition.